Choosing how to control dynamic workflows in Claude Code starts with who should be affected. If the goal is to shut workflows off for a whole group, such as every developer covered by an organization's managed settings, the key to set is `disableWorkflows`. If only your own use should change, whether that means switching workflows on or switching them off, set `enableWorkflows` instead.